**Q: Cleaning up old Datadog monitors. Anything to check before I delete one?**

Check for references first. A monitor is removed with `DELETE /api/v1/monitor/{id}`, but the `datadog-api` skill's endpoint reference, in the datadog plugin of Anthropic's claude-tag-plugins repository, attaches a warning to that call. If the monitor might be referenced by SLOs or by composites (monitors whose `type` is `composite`), call the `can_delete` endpoint before deleting:

```
/api/v1/monitor/can_delete?monitor_ids=1,2
```

The `monitor_ids` parameter holds the IDs of the monitors to check, separated by commas, so the example above asks about monitors 1 and 2 in a single request. The `DELETE` call comes after that check.